Two designers at a freight company, Oskar and Mei, have one afternoon to finish a dispatcher dashboard prototype. Out of habit they take turns. Oskar works on it, announces that he is done, and only then does Mei begin, because both worry about missing each other's work.

Claude Design makes the turn-taking unnecessary. People with edit access can work on the canvas at the same time, and they see each other's changes as they happen. Oskar opens Share and gives Mei "Can edit" access; she needs a Claude account to be invited. Then he can adjust the route list on one artboard, which is a single screen on the canvas, while she reworks the driver details on another. Changes save as they are made, so there is no Save button to coordinate around.